**Q: We have both a GPU workstation and a cluster in our lab. How does a binder-gauntlet step actually get run on each, and where should my scripts live?**

Binder-gauntlet, the binder design workflow in Anthropic's life-sciences repository, supports two routes. On Route A, a GPU machine, each GPU step is a single tool run inside the working folder. On Route B, a cluster, each GPU step becomes one batch job, set up as `cluster/README.md` describes, and the working folder is `/work` inside the job. CPU steps run wherever Claude Code is running.

File paths in the step catalogue are relative to the working folder. Any script you write for a step belongs under `jobs/`, with that script's log kept beside it.